`client.beta.sessions.resources.add()` is the Python method of the session resources API in Claude Managed Agents (beta) that attaches an uploaded file to a session that already exists. It takes the session ID, a `type` of `"file"` and the `file_id`. The returned resource has an `id` of its own, which you keep for deleting the file from the session later.

```python
resource = client.beta.sessions.resources.add(
    session.id,
    type="file",
    file_id=file.id,
)
print(resource.id)  # "sesrsc_01ABC..."
```